**Q: Our proxy receives MCP event webhooks and passes them to the agent. To keep messages small I was going to forward only `data`. Any harm?**

Yes, that breaks recovery. Under SEP-3415, the MCP Events Extension (created 2026-10-05, Final), a webhook endpoint MUST make `cursor` and `eventId` available to the consuming MCP client, through whatever channel it uses to forward events. The cursor is the position that a client supplies to resume, and cursor-based recovery on resubscribe only works if the client receives and persists it. A proxy that strips the field leaves the client with nothing to supply.

You may see a null value:

```json
"cursor": null
```

The server MAY send `cursor: null` for event types that don't support replay. In that case no recovery point exists to persist.